Prompt caching reduces what a Claude API conversation with thinking costs over multiple turns. Earlier turns, including the thinking in them, are charged at the cache read rate, and that rate varies from one model to another. One condition applies: the thinking settings have to stay unchanged between requests so that the cache continues to match.